**A week in Claude Cowork: Travis Bryant's schedule at Anthropic**

Travis Bryant leads US mid-market go-to-market at Anthropic. He describes three cadences of work, all run through Claude Cowork: daily call prep, a weekly forecast rollup to sales leadership, and quarterly territory and prospect-list work over a 4,000-account book. He says that doing all three well was once impossible. The daily and weekly cadences unfold as follows.

**Each morning.** A scheduled task, meaning one that starts by itself, runs a skill that scans his Google Calendar. If an external meeting lacks a conference room, the skill books one.

**Before each meeting.** A second skill gathers spend from BigQuery and pipeline status from Salesforce and writes a brief, which is waiting when he opens his laptop. Bryant says small daily wins of this kind come to about 90 minutes and account for most of the time he saves. He rates the scheduler as a bigger unlock than the prep skill, because he stops forgetting prep once it is no longer a slash command he must remember.

**Friday.** A scheduled skill collects opportunity records and submitted commits from Salesforce's Forecast tab, token spend from BigQuery, and notes from a handful of internal documents. It turns them into a single-page web report in the exact format leadership wants: top-line metrics, top deals, movers and decliners, and the forecast snapshot rolled up from each first-line manager. Bryant puts the saving at about three hours per week.

**Before Monday's forecast call.** The skill deploys the page to an internally shared link.

**Monday.** Bryant adds commentary. His summary of the split is "Claude builds the what; I do the why."